An evaluation harness for a chess-coaching app will run the same opening-database task across many models on the Claude API, once through the Messages API and once through Managed Agents. The developer needs the models that can reason after each lookup in both.

That ability is interleaved thinking, and on the Claude API one list of available models serves both products:

- Claude Opus 4.6, 4.7, 4.8, 5, 5.5 and 5.6
- Claude Sonnet 4.6, 5, 5.5 and 5.6
- Claude Haiku 5.5
- Claude Fable 5, 5.1 and 5.2
- Claude Mythos 5, 5.1 and 5.2, and Claude Mythos Preview

Any of these fits both halves of the harness. Claude Opus 4.5 and Claude Haiku 4.5 do not: they appear only as a Messages API beta that requires the deprecated extended thinking, with no Managed Agents listing.